Up to 16 string key-value pairs can be kept on a memory store without the agent seeing them. They exist for the owner's purposes, for instance recording which end user a store belongs to. Each key runs from 1 to 64 characters, and each value is capped at 512 characters. The Anthropic Terraform provider accepts these pairs through the optional `metadata` map of its `anthropic_beta_memory_store` resource.